**One helper's badge vanishes when another makes progress**

Lukas shows a small "waiting to retry" badge next to each subagent in his code-review app, written with the TypeScript Agent SDK. When three reviewers run at once, progress from one wipes the badge off another that is still waiting. His map of badges is keyed by `tool_use_id`, and that is the bug.

The badge is driven by `subagent_retry`, the object on `tool_progress` messages that appears while a subagent waits out an API error backoff (Agent SDK v0.3.214 or later). Parallel subagents from one assistant turn share the same `tool_use_id`, so their updates collide under that key. `parent_tool_use_id` is unique per subagent and is the right key:

```typescript
const retrying = new Map();

if (message.type === "tool_progress" && message.subagent_retry) {
  retrying.set(message.parent_tool_use_id, message.subagent_retry);
}
```